An individual account has no access to Anthropic's organization-management endpoints under `/v1/organizations`, which make up the Admin API. Simply belonging to a Claude Console organization isn't sufficient for the Cookbook walkthrough of those endpoints either. Your role in that organization has to be `admin`, `owner`, or `primary_owner`. That was the stated prerequisite of the Claude Cookbook's Python notebook "Manage your organization with the Admin API" when it was published on August 26, 2026.